# Release checklist: shipping an Agent Skill to the Claude API

Agent Skills execute in a code execution environment that offers filesystem access, bash commands and the ability to run code. What that environment can download depends on the platform, so work through these checks before releasing a Skill for use through the Claude API.

**1. Confirm the platform's limits.**

| | claude.ai | Claude API |
|---|---|---|
| Packages | Installable from npm and PyPI | No installation at runtime |
| Network | Can pull from GitHub repositories | No network access |

**2. Declare dependencies.** Write every required package into `SKILL.md`, the Skill's main instruction file.

**3. Verify each dependency.** Look up each listed package in the code execution tool documentation and confirm that it is available. On the Claude API a missing package cannot be added while the Skill is running.

**4. Check that referenced scripts exist.** A Skill that handles forms may convert a PDF into page images so that Claude's vision capabilities can pick out where fields are and what type they are:

```bash
python scripts/pdf_to_images.py form.pdf
```

`pdf_to_images.py` is a script that you, the author, have to write and bundle. Any package it imports belongs in steps 2 and 3.

**5. Search for backslashes.** Claude moves through a Skill directory the way it would through any filesystem. Paths take forward slashes, as in `reference/guide.md`, even when you author on Windows, because `reference\guide.md` causes errors on Unix systems.

**6. Send real requests.** Try the tasks that users will bring and watch whether Claude finds its way through the directory structure to the files each task needs.